**Safety prompts a plugin can settle**

Even the Claude Code engine's safety prompts are open to a person's plugin when no permission policy is set, because every ask naming nothing is then the plugin's to settle. Policy can also appear unset when it exists: a managed source counts as empty if it was denied, is still to arrive, or has been replaced by an administrator's higher source, except for whatever the engine takes from every source. Running with `--restricted` goes unnoticed as well. These are documented limits of the sec-default mod's hold on the plain prompt.